Anthropic's enterprise-search plugin includes a search skill that tells Claude to ask one clarifying question before searching when a query could mean multiple things. The skill's example lays out the possible interpretations as a numbered list whose last item is "Something else?":

```
"API redesign" could refer to a few things. Are you looking for:
1. The REST API v2 redesign (Project Aurora)
2. The internal SDK API changes
3. Something else?
```

The question comes first, and the searches across connected tools follow it.